A cohort of community development financial institutions (CDFIs) was, as of June 2026, getting help building customized financial models, with each CDFI's model trained on nothing but its own historical data. The lender providing that help applies the same rule to itself: its model relies on a machine learning classifier whose training data comes solely from its own lending history. Chief Data Officer Sachi Shenoy described both efforts on behalf of Pacific Community Ventures.